**Our shop uses a tool that the cash forecast skill doesn't mention anywhere. Are we stuck, or will Claude code something against that tool's API?**

Neither. The cash-flow-snapshot skill in Anthropic's Small Business plugin describes the connectors it names, such as QuickBooks, Xero, PayPal, Square and Stripe, as "the tested paths, not a wall." When an owner wants the forecast to use a tool that isn't connected or listed, the skill tells Claude to offer `build-connector`. That route checks the connector directory first. If the tool isn't there, it connects through Zapier. It never hand-builds against a raw API.